**Q: `ANTHROPIC_WORKSPACE_ID` is exported in my container, yet `ant` doesn't seem to send it during federated auth. What am I missing?**

A profile. Workload Identity Federation is how non-interactive workloads such as CI, servers and containers authenticate to the Claude API. Without a profile, the `ant` CLI doesn't pass `ANTHROPIC_WORKSPACE_ID` into the federation exchange, so exporting the variable isn't enough when your federation rule needs a workspace ID.

Set `workspace_id` in a federation profile, then set `ANTHROPIC_PROFILE` to that profile's name. With an existing federation profile called `container`:

```sh
ant profile set workspace_id wrkspc_01... --profile container
ANTHROPIC_PROFILE=container ant models list
```

`ant profile set` never creates a profile, so the federation profile has to exist first. Leave `ANTHROPIC_API_KEY` and `ANTHROPIC_AUTH_TOKEN` unset, since either one overrides it.